An operations manager at a shipping company is reviewing plugins for Claude and needs to decide which colleagues would actually benefit from one that reaches maritime and commodities data. He does not want to roll it out to people it was never meant for.

The listing for the Kpler MCP connector names its intended users. It is "Built for the analysts, traders, compliance officers, and operators who already use Kpler day-to-day." Two things follow for his decision. The four roles named are analysts, traders, compliance officers and operators, and the connector is aimed at people who are already regular Kpler users. For those colleagues, it offers read-only access through Claude to Kpler's intelligence, queried in plain English.